**Q: We have about 90 skills in `.claude/skills/`. In Claude Managed Agents some never show up, and there's no error anywhere. Bug?**

You've hit the cap. When a session mounts a GitHub repository, the scanner announces the first 64 skill directories, meaning it adds them to the agent's system prompt. Directories past that number are dropped silently, which explains why you see no error. With roughly 90 skills, part of your library will be missing from the agent's list.

For a large library, keep the skills that sessions depend on early and few, so that they fall within the first 64. Repository skill discovery works only on Anthropic-hosted (`anthropic_cloud`) environments and belongs to the `managed-agents-2026-04-01` beta.